Using `project_ids[]` on the Claude Compliance API's `GET /v1/compliance/apps/sessions/remote` narrows the list of cloud-run sessions to named projects. The request needs exactly one `organization_ids[]` value, must omit `user_ids[]`, and may hold only valid IDs of projects in the new projects experience, which excludes classic projects. Otherwise it returns a 400 `invalid_request_error` such as these:

```text
project_ids[] requires exactly one organization_ids[] value.
```

```text
project_ids[] cannot be combined with user_ids[].
```